One setting on an outside key entry needs changing, and Tomás, a developer at a game studio, worries that he must resend every other setting or lose them. With the Claude API he does not have to. Update External Key performs a partial update of an external key config, and any field omitted from the request is left unchanged:

```
POST /v1/organizations/external_keys/{external_key_id}
```

Tomás replaces `{external_key_id}` with the ID of the config and sends only the field he wants to change. The method is **POST**, on the same path that **GET** uses to retrieve a config and **DELETE** uses to remove one. If the organization's Workspace Policy lists the key as an allowed key, it can't be reconfigured; the error code for that case is `external_key_in_workspace_policy`, with HTTP status 400.